**Q: Our team's CLAUDE.md has been in the repo for ages and it's bloated. Is there anything in Claude Code that helps decide what to cut?**

Run the `/doctor` checkup, which proposes trims for a checked-in CLAUDE.md. Its dividing line is whether Claude could work the information out from the codebase itself.

Content that Claude can derive gets cut. Directory layouts, dependency lists, and architecture overviews are typical examples. Content that stays includes pitfalls, the rationale behind decisions, and conventions that differ from tool defaults. So a pasted folder tree would be a candidate for removal, while a note explaining why your team departs from a tool's default would be kept.